**Q: Need authoritative links for my budget spreadsheet: Claude rates on Google's managed offering and on Bedrock.**

Cite the cloud providers' own pages. Both platforms are partner-operated, so the provider invoices you and publishes the official prices.

For Claude Models on Google Cloud (Google managed), Google lists them at cloud.google.com/vertex-ai/generative-ai/pricing#claude-models. For Claude on Amazon Bedrock, AWS lists them at aws.amazon.com/bedrock/pricing/.

Make sure each link matches the product you actually use. The Google page is the reference for the Google managed offering, which is distinct from Claude Models on Google Cloud (Anthropic managed). The AWS page is the reference for Bedrock, which is distinct from Claude Platform on AWS. Those two Anthropic-operated platforms are billed through a marketplace.